# Code review: a Python pager for List Code Artifacts

A teammate submitted this Python script, built on the `requests` library, to collect every Artifact from the List Code Artifacts endpoint of the Claude Compliance API:

```python
URL = "https://api.anthropic.com/v1/compliance/apps/code/artifacts"
headers = {"Authorization": key}
params, found = {}, []
while True:
    body = requests.get(URL, headers=headers, params=params).json()
    if not body["data"]:
        break
    found += body["data"]
    params["page"] = base64.b64decode(body["next_page"]).decode()
```

**Headers.** Anthropic's example call sends `Authorization: Bearer $ANTHROPIC_COMPLIANCE_API_KEY`, taking the Compliance API key from an environment variable, and the script drops the `Bearer` word. The script also leaves out `anthropic-version`, which that example sets to `2026-10-21`.

**Stopping rule.** The 200 body consists of `data` (the Artifact objects), the boolean `has_more` and the pagination token `next_page`. An empty `data` array does not mark the end, because pages may be short or empty while `next_page` is still set. The loop should run until `next_page` is absent.

**Token handling.** A token such as `cGFnZV90b2tlbl9leGFtcGxlXzE3MzQ1Njc4OTA=` is opaque, and its format may change without notice. It goes back untouched as the `page` query parameter, with no decoding.

The revised version:

```python
import os
import requests

URL = "https://api.anthropic.com/v1/compliance/apps/code/artifacts"
headers = {
    "anthropic-version": "2026-10-21",
    "Authorization": f"Bearer {os.environ['ANTHROPIC_COMPLIANCE_API_KEY']}",
}
params, found = {}, []
while True:
    body = requests.get(URL, headers=headers, params=params).json()
    found += body["data"]
    if not body.get("next_page"):
        break
    params["page"] = body["next_page"]
```

One caveat remains. Results are sorted by Artifact identifier and not by creation time, so an Artifact published during the run may land before the cursor and be missed. An export that must be complete at a point in time needs another enumeration once publishing has quieted.